**Q: Our bucket is already active. Can I call the activate endpoint again as a health check, to confirm the setup still verifies?**

That won't test anything. The Claude API's beta Activate External Storage method (`POST /v1/organizations/external_storage/{external_storage_id}/activate`) verifies only storage that is pending. When the External Storage, meaning the bucket in your organization's own cloud account, is already available, active or draining, the method hands it back unchanged and skips every check.

A successful response for storage in one of those three states therefore tells you nothing new about whether the bucket would pass verification today. It also means a repeated call leaves available, active or draining storage exactly as it was.